`limited` and `unrestricted` are the two `networking` types on an `environment_variable` credential in a Claude Managed Agents vault. The setting determines the outbound hosts for which the sandbox's placeholder can be replaced with the real secret.

```json
{"type": "limited", "allowed_hosts": ["api.notion.com"]}
```

```json
{"type": "unrestricted"}
```

`limited` names the hosts explicitly and is strongly recommended, since the key is then never sent to an unauthorized host. `unrestricted` is for the case where the domains can't be enumerated in advance.